**Briefing: Tracking and Capping Claude Code Spend with the Claude Apps Gateway**

**Status.** On June 29, 2026, Anthropic announced the Claude apps gateway for Amazon Bedrock and Google Cloud and described it as available that day. It is a control plane for Claude Code that an organization hosts itself.

**The problem Anthropic described.** By Anthropic's account, an organization running Claude Code on those two platforms previously had to stand up separate tooling to see what each developer spent. It also had to provision a cloud credential for each developer and push settings to every laptop by hand.

**How usage is measured.** Measurement begins in the Claude Code client, which stamps a usage metric for every request. The gateway then relays each metric over the OTLP protocol to a collector, the system that receives the per-user usage reports. The customer configures and operates the collector, which is in the customer's network, and the data is kept on the customer's retention schedule.

**How spend is limited.** The gateway offers spend caps along two dimensions:
- Period: daily, weekly, or monthly.
- Scope: per organization, per group, or per user.

An administrator could, for example, apply a monthly limit to the organization and a daily limit to a single user.